**Q: I've built a few agents on computer use, and I noticed Anthropic's browser automation quickstart dropped `cursor_position`. My guess is that you don't need to track the pointer once you can target page elements directly. Is that the reasoning?**

Yes, that matches the explanation in the README for browser-use-demo, the Browser Automation Demo in the claude-quickstarts repository. It calls `cursor_position`, the computer use action that gets the cursor's current (x, y) pixel coordinate, "less relevant for browser automation". Its reason is that the `ref` parameter provides reliable element-based targeting, which replaces the need for cursor tracking. A `ref` is an identifier for a page element, generated by the demo's JavaScript utilities. The `read_page` action returns the DOM tree with those refs, and mouse actions such as `left_click` accept either a `ref` or a `coordinate`.